**No 400, so the blank turn in my history is harmless, right?**

*My Claude conversation has an assistant response with zero content blocks, followed by a late `tool_result` for a build. The request went through.*

It goes through because the Messages API accepts an empty response in `messages` with a late async tool result after it. A late result is the second `tool_result` that you send for a call that you first answered with `status: "running"`. Validation won't flag this arrangement, so error monitoring won't either.

The problem shows up in what Claude does next. It might call `wait`, the tool it uses when it has nothing to do until a result arrives, and not report the build outcome that you just delivered. Leave empty responses out of `messages` to avoid that.